**I run Claude Code in `bypassPermissions` mode and have an allow rule for this MCP tool, yet it prompts me every single time. Is that a bug?**

Probably not. Check whether the MCP server's author set `_meta["anthropic/requiresUserInteraction"]` to `true` in the tool's `tools/list` entry. For a tool marked that way, Claude Code displays the permission prompt on each call Claude makes, including in the `acceptEdits`, `auto`, and `bypassPermissions` permission modes. The prompt has no "don't ask again" option, and allow rules matching the tool don't skip it.

Two situations end in a refusal. In `dontAsk` mode, or in a `-p` run where nothing can answer the prompt, Claude Code denies the call instead of prompting.